Gideon, who administers Claude Desktop for a small software consultancy, uses `blockReadsOutsideWorkingDirectories` so that sessions stay within their own project folders. A developer reported that in Auto mode a shell command looking at a neighboring folder brought up no question, as it once had. The consultancy's third-party (3P) deployment uses Anthropic's API directly.

This matches a change in Claude Desktop v19.39161.1 (2026-12-17). Where Claude uses Anthropic's API directly, a shell command in Auto mode that may read outside the session's folders stopped asking, and Auto mode's safety check decided instead.

The change was limited to shell commands. Claude's file tools still refused reads outside the session's folders. Gideon can tell his team that with `blockReadsOutsideWorkingDirectories` in Auto mode, a file tool refuses an outside read, while a shell command is judged by the safety check without asking the person.